# Code review: constraints that fail and constraints that do nothing

This raw JSON Schema was submitted for use with structured outputs on the Claude API, where a schema defines the shape of Claude's output. Some of the rules cited differ on Claude 5.5 and earlier models.

```json
{
  "type": "object",
  "properties": {
    "title": { "type": "string", "maxLength": 80 },
    "rating": { "type": "integer", "minimum": 1, "maximum": 5 },
    "price": { "type": "number", "ge": 0 },
    "tags": { "type": "array", "items": { "type": "string" }, "minItems": 3 }
  },
  "required": ["title", "rating", "price", "tags"],
  "additionalProperties": false
}
```

**`rating`, blocking.** Numerical constraints such as `minimum`, `maximum` and `multipleOf` cause a 400 error. An `enum` of the numbers 1 to 5 expresses this range in a supported way.

**`tags`, blocking.** Only 0 and 1 are valid for `minItems`, and other array constraints are rejected too.

**`title`, silent gap.** The API takes `minLength` and `maxLength` without complaint and then doesn't enforce them. Add a length check in the application code.

**`price`, silent gap.** Pydantic's `ge` sits on a number here, so it is accepted and not enforced. The same goes for `gt`, `le`, `lt`, `multiple_of`, `max_digits`, `decimal_places` and `example`. These keywords trigger a 400 error only on an object or next to `anyOf` or `$ref`.

**Alternative.** Most SDK helpers can transform a schema with unsupported constraints. The Python and TypeScript helpers for JSON outputs also move nonstandard keywords, meaning those outside JSON Schema, into `description`. A raw schema like this one gets no such treatment, and neither does a strict tool (`strict: true`), so the author removes those keywords by hand.